A Claude API bill that runs 10 percent above list prices in every token category, cached tokens included, matches US-only inference. On Claude 4.6 and later models, that option raises input, output, cache write and cache read prices by 1.1x, whereas the default global routing adds nothing. For Claude Haiku 5.5, the surcharge also lands on the higher rates that prompts over 100,000 tokens pay. The request parameter behind the choice is `inference_geo`, with the values `"us"` and `"global"`.